# Worked example: connecting Claude Desktop on 3P to a gateway with an API key

An IT team runs an inference gateway that expects its credential in an `x-api-key` header. Three gateway keys describe that connection:

```json
{
  "inferenceGatewayBaseUrl": "https://llm-gateway.example.com",
  "inferenceGatewayApiKey": "YOUR_GATEWAY_KEY",
  "inferenceGatewayAuthScheme": "x-api-key"
}
```

**The address.** `inferenceGatewayBaseUrl` takes the full URL of the gateway endpoint and has been supported since version 1.2581.0.

**The credential.** `inferenceGatewayApiKey`, from the same version, holds the gateway's API key as a string. The team cannot enter it in the Admin Console, where this key is unavailable.

**The header.** `inferenceGatewayAuthScheme` (since version 1.3036.0) controls how the credential travels on the wire. Its default, `bearer`, produces an `Authorization: Bearer` header, which this gateway does not expect, so the team sets `x-api-key`. An older value, `"sso"`, is deprecated in favor of `inferenceCredentialKind: "interactive"`; it continues to work and has no end date.

**The delivery.** The team puts these values in an MDM (mobile device management) profile, so users are not asked to approve the gateway URL. A URL set in the local configuration file or the Enterprise Admin Console also needs no approval. Had a bootstrap server delivered it, the URL would take effect only once the user approved it, except where machine-scoped device management set that server's address. The `trustBootstrapDelivery` key overrides that default.